**Pointing a smart report at the right product**

Before a steering committee meeting, a program manager at a telecom company wants a report covering the teams that now use chat and task work in a single Claude conversation. He looks through the product choices for a word like "new" and isn't sure which to select.

Smart reports can run against the new unified Claude experience, the Enterprise feature that brings chat and Cowork together on web, desktop, and mobile. While creating the smart report, he reaches the step of choosing the products to run it for. The option to choose there is "Chat and Cowork unified."

That is the same name the experience carries in admin settings and usage reports, and it is where members' chat and Cowork usage is filed once they have access.